A rate computed from an organization's own Claude API reports isn't always ready to use. Consider a workload that sends both short and very long prompts to a Claude model priced by prompt length. Dividing its cost by its token counts through the Usage and Cost Analytics API produces a number, but that number needs verification before it sizes any savings. The check is a comparison against Anthropic's Pricing page, where this length-dependent scheme is called long context pricing.